**Where conversations, artifacts, and saved memory are stored**

Looking for a researcher's conversation history, saved memory, or project files and artifacts leads to the machine where the work was done. Stored credentials and most settings sit in the same place. All of it lives in a folder that Anthropic neither hosts nor syncs, namely the local folder on the computer running the Claude Science desktop app, the standalone app that has now closed.